**Q: `ANTHROPIC_BASE_URL` points at our LLM gateway and every Claude Code request ends in `Connection dropped`. It can't be tool search, since that's off behind gateways unless you enable it, right?**

That was true before v2.1.304, when tool search stayed off behind a gateway unless you turned it on with `ENABLE_TOOL_SEARCH`. It no longer holds. By default, Claude Code now sends tool search fields in its requests: `defer_loading` tool fields and `tool_reference` blocks, together with the `anthropic-beta` header that enables them.

When `ANTHROPIC_BASE_URL` already points at your gateway and every request ends in `Connection dropped`, check that both the gateway and the upstream behind it accept those fields.